**Backgrounding every running task at once in Claude Code**

When bash commands and agents are running in the foreground of a Claude Code session, a single keypress moves all of them to the background at the same time. This unified backgrounding for commands and agents was added in Claude Code 2.1.0, and the shortcut that triggers it is Ctrl+B.